**Claude Opus 4.5 deprecation status**

Claude Opus 4.5, the extended-thinking-only model that supports the `effort` parameter, is deprecated on Anthropic-operated platforms. That status describes the platforms Anthropic runs itself. Partner-operated platforms are handled differently, because each of them sets its own retirement schedule. The timeline that applies to a given Claude Opus 4.5 deployment therefore depends on who operates the platform serving it.